Code that reacts to more than text, such as a content block finishing, should iterate a `MessageStream` directly in the Anthropic Python SDK and branch on `event.type`. Code that just displays the words as they arrive has no need for that branching. For that case the stream exposes an iterator limited to text deltas, the `.text_stream` lens.

```python
async with client.messages.stream(
    max_tokens=1024,
    messages=[{"role": "user", "content": "Say hello there!"}],
    model="claude-sonnet-5-6",
) as stream:
    async for text in stream.text_stream:
        print(text, end="", flush=True)
    print()
```

In this example `client` is an `AsyncAnthropic` client.